A student building a study schedule with the Law Student plugin in Anthropic's claude-for-legal repository is meant to get single questions in turn, not one bulk prompt, and to see a prose summary for confirmation before anything is saved. The questions cover when the exam is, which subjects it includes, where the student is strongest and weakest, how many weekly hours are realistic, what else fills the week, which study methods they prefer and how many days off they take. Claude then changes the plan according to the student's reply. These instructions come from the `study-plan` skill.